**`create_skill_version` helper in the Claude Cookbook**

`create_skill_version(client, skill_id, skill_path)` is a helper function defined in the Claude Cookbook notebook on custom skills for Claude. It wraps the Anthropic Python SDK method `client.skills.versions.create` in try/except. On success it returns a dictionary with `success` set to `True`, plus `version_id` and `created_at`. On failure it returns `success` set to `False` and the exception text under `error`.

```python
from anthropic import Anthropic
from anthropic.lib import files_from_dir

def create_skill_version(client: Anthropic, skill_id: str, skill_path: str):
    """Create a new version of an existing skill."""
    try:
        version = client.skills.versions.create(skill_id=skill_id, files=files_from_dir(skill_path))
        return {
            "success": True,
            "version_id": version.id,
            "created_at": version.created_at,
        }
    except Exception as e:
        return {"success": False, "error": str(e)}
```